Looking at her surface marker plots, a translational researcher sees background noise across many cells and would like cleaner protein values before she interprets them.

totalVI, the scvi-tools model for CITE-seq data (RNA plus surface proteins), provides denoised protein values, with background noise removed from the protein measurements. They are the second value returned by `get_normalized_expression` on a trained model. The reference in the scvi-tools skill of Anthropic's Bio-Research plugin discards the first value with `_` and stores the second in `adata.obsm["protein_denoised"]`:

```python
_, protein_denoised = model.get_normalized_expression(
    return_mean=True,
    transform_batch="batch1"  # Optional: normalize to specific batch
)

adata.obsm["protein_denoised"] = protein_denoised
```

The `transform_batch` argument is optional and normalizes to a specific batch, here `"batch1"`. She can leave it out and pass only `return_mean=True`.